**Deciding whether a sentiment analysis model is good enough**

Judging a sentiment analysis model calls for a number and a threshold. The threshold should be a specific target, drawn from what industry benchmarks show and from the results of earlier experiments. The number should be a quantitative metric, with F1 score as a named example. Anthropic's Claude documentation gave this guidance in the version that supplied the knowledge base for the Claude Cookbook's July 2, 2024 guide on retrieval augmented generation.